**Threads have separate event streams, so will I miss a worker that's stuck waiting on me?**

*I read that each subagent in a Claude Managed Agents (beta) session is context-isolated. I only listen to the session stream, and that worries me.*

The session stream is enough. Whenever a subagent needs your client, its request is cross-posted to the primary thread, with `session_thread_id` identifying the originating thread. This covers tool calls paused for approval (under `always_ask`, or under `auto` when no determination was made) and custom tool calls waiting for your result. Answer with `user.tool_confirmation` or `user.custom_tool_result`.

One case stays off the primary thread: a call that the server denies under `auto`. Its event and error tool result appear only on the subagent's own stream, and the subagent keeps running.